Running Claude Code without any special setting leaves the code-modernization plugin working as usual: its commands, agents and workflows are unchanged, and no pane appears beside the transcript. To get the pane, a user launches Claude Code as `CLAUDE_CODE_ENABLE_FUNCTION_HOOKS=1 claude`. That flag enables function hooks, which are early access and off unless requested, and they are what the plugin's live progress pane is built on.